A quality analyst at a surgical center has Claude build a summary of readmission cases during a conversation. He likes the result and considers publishing it as a page for colleagues, or rebuilding it in a desktop session on his computer.

What he made is an artifact in chat. In Claude Enterprise, Artifacts in chat are covered as Eligible Services under versions of Anthropic's Business Associate Agreement (BAA) accepted after 12/2/25, provided the Primary Owner has activated HIPAA compliance and accepted the BAA.

Both of his next ideas leave that coverage. Published artifact pages are not covered. Neither are artifacts in Cowork (local mode) or Code (local mode), where local mode means a session on the member's own computer. These exclusions hold even if his organization can access the options, so the case summary should stay an unpublished artifact in chat.